To keep Claude Desktop on a third-party (3P) setup alone, an administrator needs several things in place. The profile must also contain the provider or `bootstrapUrl`, because otherwise the app opens Claude.ai's sign-in. For devices on older versions, `disableDeploymentModeChooser` should be `true`, since it is the only key they read, even though Setup stopped offering it. The setting itself, introduced in v4.16336.0 on 2026-11-03 and never read from a bootstrap server, is `deploymentMode` with the value `3p`. Its alternatives are `1p` (Claude.ai sign-in only) and `any` (each person's choice).